A small game studio keeps its bug reports in a tracker with its own API. The producer, Tomasz, wants to ask about open bugs while chatting with Claude. The programmers want the same data while working in Claude Code. A third colleague is building a triage bot on the Claude API. Tomasz assumes this means three separate integrations.

It does not. An MCP server (MCP is the Model Context Protocol, an open-source standard) can connect Claude to the tracker's API. Once that connection exists, Claude can use the API in three places: in chat, in Claude Code, and in apps built with the Claude API. Those are the three settings the studio works in, so the producer's questions, the programmers' coding sessions and the triage bot can all be served by building an MCP server for the tracker.